**For a Claude Code PermissionRequest hook, I assumed I'd use `permissionDecision` and put `updatedInput` right under `hookSpecificOutput`, same as PreToolUse. Correct?**

No, the shape is different. `PermissionRequest` wraps its answer in a `decision` object inside `hookSpecificOutput`, and both `behavior` and `updatedInput` belong in that object:

```json
{
  "hookSpecificOutput": {
    "hookEventName": "PermissionRequest",
    "decision": {
      "behavior": "allow",
      "updatedInput": {
        "command": "npm run lint"
      }
    }
  }
}
```

This output approves the request for the user and rewrites the tool's command to `npm run lint`. The layout you described, with `permissionDecision` and `updatedInput` directly under `hookSpecificOutput`, is the one for `PreToolUse`. In a `PermissionRequest` hook, `behavior` is either `allow` or `deny`, and modifying the input is something you do when allowing.